How a draft written by Claude goes into an open Outlook email is reported to Anthropic through a few fixed labels: the email's format (HTML, plain text, or not stated by Outlook), the Office call that inserted the text or was refused, and a broad range for the time since Outlook last reported another item open, or that no such report came since the add-in loaded. Classic Outlook for Windows also contributes the range its Office build number falls in. Claude for M365 attaches them to the metric that counts presses of Insert. They don't appear on traces or usage events, although both carry the Office version.